Earlier Claude models offer a manual mode built around `budget_tokens`, known as extended thinking. With Claude Opus 4.7 the amount of thinking is chosen by the model itself, and the developer influences it through the effort parameter. A Claude API request to Opus 4.7 that leaves effort unset gets the default value `high`. This model-directed, effort-steered behavior is called adaptive thinking.